**What has to happen before `PreviewVideoReceived` fires**

Each `PreviewVideoReceived` event in a Zoom Video SDK WinForms app results from an `onRawDataFrameReceived` callback whose frame has been converted from YUV to RGB. Those callbacks follow a Raw Data Pipe subscription, the rendering route in which the app draws the video itself. Earlier still, a `VideoPreviewHandler` holding `gcroot<ZoomSDKManager^>` is created, and the very first step builds the native SDK with `CreateZoomVideoSDKObj()`. The Zoom plugin's guide assigns this whole chain to the C++/CLI layer.